**Claude Managed Agents and platform availability**

Claude Managed Agents (beta) may not be available on the platform through which a developer uses Claude. Availability therefore has to be confirmed before the product is chosen. This holds even where Managed Agents otherwise fits well, for example a large job that repeats one step across many items. If it is absent from the developer's platform, it is not a candidate alternative to the Messages API for that job.